**Default model and time limit for the security review**

Twenty minutes and Opus 5.6 are what a workflow gets when it leaves the time limit and the model unset in Anthropic's claude-code-security-review GitHub Action. To allow the Claude Code analysis a different number of minutes, set the optional input `claudecode-timeout` (default `20`). To pick a different Claude model by name, set the optional input `claude-model` (default `claude-opus-5-6`).

```yaml
claudecode-timeout: 20
claude-model: claude-opus-5-6
```